**How a charge finds the right customer**

For Claude usage to land on a linked customer's bill, the request has to identify that customer. Claude Platform's Linked billing beta allows this in two forms. A back end can name the customer's user profile while presenting its own credential, or it can present the customer's OAuth access token, which is able to bill that one customer and nobody else. Either way, the account doing the billing is the same: the app's operator service account, which the customer's token counts as.